**Q: People at conferences ask what I work on and I freeze. Does the Bio-Research plugin offer a fill-in-the-blank script for a quick pitch?**

It does. Skill 8 (Integration and Synthesis) of the scientific-problem-selection skill gives a four-line template for a 1-minute elevator pitch:

- "I'm working on [problem] because [why it matters]"
- "Current approaches are limited by [gap]"
- "My angle is [approach] which is novel because [what's new]"
- "This will [impact] and I have [advantage]"

You replace each bracket with details from your own project. Skill 8 says to practice the pitch until it is natural, passionate and memorable.